Tracing a family tree can take one record lookup or six, and a genealogy app's developer can't know in advance. Her workaround always calls Claude three times, which cuts long searches short.

The Claude API signals when more work remains. A `stop_reason` of `"tool_use"` means Claude has requested tools, so a hand-written agentic loop repeats while that value holds: run the tools, append the assistant content and the results, call again.

In the Python SDK, after a first `client.messages.create()` call, with `run_tool` as her own dispatcher function:

```python
while response.stop_reason == "tool_use":
    tool_results = [
        {
            "type": "tool_result",
            "tool_use_id": block.id,
            "content": json.dumps(run_tool(block.name, block.input)),
        }
        for block in response.content
        if block.type == "tool_use"
    ]
    messages.append({"role": "assistant", "content": response.content})
    messages.append({"role": "user", "content": tool_results})
    response = client.messages.create(
        model="claude-opus-5-6", max_tokens=1024, tools=tools, messages=messages
    )
```

Once the loop exits, she reads the text block of the last response.